The security baseline in the Zoom plugin's Setup Guide for the Meeting SDK on Electron closes with this instruction: "Validate all IPC boundaries between renderer and main process." IPC stands for inter-process communication, here the exchange between Electron's renderer process and its main process. The rule covers all of those boundaries. It is the third baseline item in the guide, which is part of the partner-built Zoom plugin in Anthropic's knowledge-work-plugins repository.